Claude Platform on AWS assigns data processing to two parties according to the kind of data. Anthropic is the data processor for inference inputs and outputs, meaning what is sent to a Claude model and what it returns. AWS processes billing metadata and identity metadata under the marketplace model. Customers who use Claude through this platform are subject to Anthropic's data use terms, published at anthropic.com/legal.